A freelance web developer opens an SSH session in Claude Desktop to a client's staging server. The message says `Claude Code won’t start on <host>` and includes `[CLI_UNRESPONSIVE]`. He is about to delete the connection and type in all of its settings again.

A much smaller step comes first. The message belongs to a group that Claude Desktop shows when the SSH login succeeded but it couldn't copy Claude Code to `~/.claude/remote/` on the remote machine or start it there. The code in square brackets points to the fix, and for `[CLI_UNRESPONSIVE]` the fix is to wait a minute and then try again.

If the same message comes back after that, he sends the machine's administrator the full message, with the code included, together with Claude Desktop's logs.